Code that streams a Claude API response in Ruby often needs the whole message once generation is over, in addition to the fragments. The Ruby SDK has a single call that holds until the stream ends and hands back the assembled message. That call is `accumulated_message`, made on the object that `client.messages.stream` returned.

```ruby
stream = client.messages.stream(
  model: :"claude-opus-5-6",
  max_tokens: 64000,
  messages: [{ role: "user", content: "Write a haiku" }]
)
stream.text.each { |text| print(text) }
message = stream.accumulated_message
```